**SSE4.2 and Claude Code on x64 Linux**

SSE4.2 is a CPU instruction set that the Claude Code native binary requires on x64 Linux. Older processors don't have it, and a virtual machine can hide it from the guest system. Without it, `claude` or the installer prints `Illegal instruction`. This command tests for it:

```bash
grep -m1 -ow sse4_2 /proc/cpuinfo
```

Empty output means SSE4.2 is missing. No native-binary workaround exists, and alternative install methods download the same binary.